An IT administrator, Oyelaran, is preparing a fresh development machine for a new hire. The project is a git repository, and the security-guidance plugin for Claude Code is installed so that Claude reviews its own code changes for vulnerabilities. He has not set up any credentials yet, and he wants to know which security checks to expect on the machine in that state.

Only one layer runs. When a Claude Code session has no Anthropic authentication and no third-party provider configured, the plugin skips its model-backed reviews, which are the end-of-turn review and the commit review. The per-edit pattern check makes no model call, so it keeps running.

Oyelaran can remove this cause by giving the session Anthropic authentication or by configuring a third-party provider such as Amazon Bedrock or Google Cloud's Agent Platform. On a third-party provider, the model-backed reviews also need Python 3.10 or later and the Claude Agent SDK install to succeed.